**Diff views and repository git filters**

Diff views in Claude Code's sandboxed, cloud and Remote Control sessions changed in version 2.1.348 on December 15, 2026. For any file that the repository's own git filters change, the view began to show no content. Notebooks under `nbstripout` were the example given. The change was stated for those three kinds of session and for filters belonging to the repository itself.